**`reach` when a Markdown file cannot be read**

In the Plugins API for Claude Enterprise organizations, `reach` classifies a Plugin's served version as `contained`, `privileged`, `remote` or `null`. It is never `contained` if the frontmatter or text of a skill, command, or other Markdown file that could change the value could not be read or was past a size limit. In that situation `reach` comes back as `null` or `privileged`. It can also be `remote`, when something else the version declares, such as an MCP server, makes it so.